# Questions administrators ask before spreading an MCP tunnel across machines

These answers apply to MCP tunnels in Claude Enterprise. An *install* is one copy of the tunnel stack, deployed either to a cluster with the Helm chart or to a host with Docker Compose.

**Does a second machine need a second tunnel?**
No. A single tunnel can run on several clusters or hosts at once, and each of them has its own install of the tunnel stack.

**What does the extra install buy us?**
It covers two needs. The tunnel keeps serving if one cluster or host stops. You can also relocate the tunnel by adding an install in the new place and then removing the old one.

**How far can we scale out?**
The ceiling is three tunnel clients for the whole tunnel, counted across every install. Each pod or host accounts for one tunnel client, so an added Docker Compose host takes one of the three. A cluster with two pods plus one host already reaches the limit.

**Our tunnel has been in claude.ai for a while. Does that change anything?**
It does if the tunnel dates from the research preview. Open its page in claude.ai. A **Beta** badge, the label **Beta token**, or a missing **Connect tokens** section marks a research preview tunnel. In that case, read the guidance on upgrading from research preview first.

**We issue our own server certificate. Who renews it when there are several Docker Compose hosts?**
You do, on each host. The arrangement in which the first host renews the certificate and you copy it to added hosts belongs to tunnels where setup issues the certificate. When you are the issuer, every host needs its server certificate renewed.